**How the Claude Code Base Action keeps MCP servers working**

Ensuring that MCP servers work correctly is the reason the Claude Code Base Action, the GitHub Action for running Claude Code in custom workflows, fixes one setting on its own. Whether a workflow passes its Claude Code configuration as a settings file or as inline JSON in `settings`, the action always gives this option the value `true`. The option in question is `enableAllProjectMcpServers`.